**Claude apps gateway won't start after enabling `forward_user_identity`**

*I figured `forward_user_identity: true` was harmless to switch on everywhere, so I added it to my normal `provider: anthropic` upstream with no `base_url`. Now the Claude apps gateway refuses to start. Why?*

That refusal is deliberate. With no `base_url`, the upstream points at the Anthropic API, which is the default, and the gateway won't start when `forward_user_identity` is set on an upstream aimed there. The option exists for proxies you run yourself: it sends developer emails to whatever server `base_url` names, so it belongs only on an upstream whose `base_url` is a proxy you operate. Either remove the line from this upstream in `gateway.yaml`, or set `base_url` to your own proxy. The option requires a gateway on Claude Code v2.1.233 or later.